A search for a ready-made refusal-fallback program succeeds in all but one of Anthropic's SDK repositories on GitHub. In that one repository the `examples/` directory exists and holds runnable programs, yet none of them is the `fallbacks` example set covering middleware registration on the client, fallback state, or the `fallbacks` parameter handled on the server. The repository with this gap belongs to the Rust SDK and is found at `https://github.com/anthropics/anthropic-sdk-rust`.